Dynamic workflows free up the main session thread in Claude Managed Agents (beta). A dynamic workflow is a program that Claude writes to orchestrate many agents in the background, handing context and results between them programmatically. Because that traffic needs no direct involvement from Claude, the main thread can communicate with the user in the meantime. It can also check in on a running workflow, or on several of them, and report on progress.